Two consoles can produce an API key for Claude, but only one produces a key that the Claude Platform on AWS endpoint accepts. A key made in the standard Claude Console at platform.claude.com is meant for first-party API access and won't work there. The working key comes from the AWS Console, which manages keys for this platform. Navigate to **Claude Platform on AWS → API keys** and copy the value that appears after clicking **Generate a key**.